**Activity logging in the Small Business plugin's CRM field mapping**

Activity logging is a row of the field mapping in `crm-of-record.md`, part of Anthropic's Small Business plugin, and it gives the form an activity takes in each CRM. In HubSpot it is a note on the contact timeline. In Salesforce it is a `Task` for a call or email, or an `Event` for a meeting, with `WhoId` set to the contact and `WhatId` set to the opportunity. In Zoho CRM it is a record in `Calls` or `Tasks`, or a Note.